**Is trimming an old message safe if I'm willing to pay for a cache miss?**

*To save context, my agent shortens earlier messages before each Claude API call. It uses thinking and passes the thinking blocks back. I accept losing prompt cache hits.*

A miss may not be the only cost. On Claude models with preserved thinking, a request that sends thinking blocks back can be rejected with a 400 error if you edited an earlier message. The same risk comes with editing the tools or the system prompt.

For instruction and tool changes, avoid the edit. On a model that supports mid-conversation system messages, append a `{"role": "system"}` message carrying the instruction text. A tool definition goes in a `tool_addition` block, which needs the `inline-tools-2026-09-15` beta header and a platform that accepts it.